"Webhooks Time Out" is a heading in the deployment troubleshooting guide of the Zoom plugin's team-chat skill. It covers Zoom Team Chat webhooks that time out, and its advice is a single sentence: "Respond fast and move long-running work to async jobs." The Zoom plugin, which helps plan, build and debug Zoom integrations, is a partner-built Claude plugin in Anthropic's knowledge-work-plugins repository.